When an adviser's communication reaches more than one person and, directly or indirectly, offers advisory services to prospective clients or private fund investors, it falls under the Marketing Rule. The same holds when what is offered is new or additional advisory services for current clients or private fund investors. Paying for a testimonial or endorsement, in cash or in non-cash form, has that effect too. The SEC compliance checklist in Anthropic's Claude for Financial Advisors plugin, dated as a July 2026 snapshot, classes each of these as an advertisement under Rule 206(4)-1.